**`anthropic-version` header on Get Spend Limit Increase Request**

`anthropic-version` is a request header that the Claude API's Get Spend Limit Increase Request endpoint accepts. Its value is a string, and on this endpoint the header is optional. The curl example for retrieving a spend limit increase request includes it with the value `2026-10-21`:

```bash
curl https://api.anthropic.com/v1/organizations/spend_limit_increase_requests/$SPEND_LIMIT_INCREASE_REQUEST_ID \
    -H 'anthropic-version: 2026-10-21' \
    -H "Authorization: Bearer $ANTHROPIC_API_KEY"
```